**Taking over updates of Claude Duet for Mac**

By itself, Claude Duet for Mac downloads updates and usually installs them when the user quits. An organization on Team, or on Enterprise in the private beta, can stop that behavior, but it then takes on the job of deploying each new version, because the manual Check for Updates command stops working as well. The key responsible is `disableAutoUpdates`, set to `true` and enforced in a configuration profile for the `com.anthropic.aibo.macOS` preference domain.